Static AWS keys are not needed for a GitLab CI job to call Claude on Amazon Bedrock, because the job can assume an IAM role through OIDC. An administrator first turns on Amazon Bedrock and requests access to the Claude models to be used, then adds an IAM OIDC provider for GitLab unless it already exists. Next comes an IAM role that trusts this provider and is limited to the project and its protected refs, with least-privilege permissions for the Amazon Bedrock invoke APIs attached. This is the required Bedrock setup for Claude Code GitLab CI/CD, which is in beta.